`API_URL` is the environment variable from which `setup init` can read the Claude API base URL, and `--api-url` is the matching flag. The value is required and has no default, so one of the two must provide it. `setup init` provisions an MCP tunnel on Claude Platform, where the feature is in research preview. The flag form under Compose:

```bash
docker compose run --rm setup init \
  --api-url <claude-api-base-url> \
  --output dir:/path
```